Before a Claude Console workspace can be given access to a program such as the Cyber Verification Program, Anthropic has to issue something to the organization first. Until that happens, nothing appears for an organization Admin to enable. The item Anthropic issues is called a grant, and the route to obtaining one starts with an application through the Verification Portal, which lists the available programs.